A biology graduate student has a microscope picture saved as `image.png` and has been typing the file name into her prompt, hoping Claude will look at it. With Claude on Amazon Bedrock, the picture's bytes belong in an image part of the user message. In Python, she opens the file in binary mode (`"rb"`), reads it, and places the result under `source` and `bytes`:

```python
with open("image.png", "rb") as f:
    image_bytes = f.read()

add_user_message(messages, [
    {
        "image": {
            "format": "png",
            "source": {"bytes": image_bytes}
        }
    },
    {"text": "What do you see in this image?"}
])
```

The image part has two fields: `format`, here `"png"`, and `source`, which carries the bytes. The text part next to it holds her question. `add_user_message` is the helper function from the Claude Academy course "Claude with Amazon Bedrock".